**Q: I need two custom headers for our LLM gateway and I'd rather keep them in a Claude Code settings file than in my shell. But each header goes on its own line, and JSON won't let me break a string. Is this possible?**

Yes. Put `ANTHROPIC_CUSTOM_HEADERS` in the settings file's `env` block and separate the `Name: Value` pairs with `\n`, because a JSON string can't run across several lines:

```json
{
  "env": {
    "ANTHROPIC_CUSTOM_HEADERS": "X-Org-Route: prod\nX-Tenant: example"
  }
}
```

Be aware that routing and tenant header names such as `X-Org-Route` and `X-Tenant` fall into the category of headers that need approval. If you place them in a project settings file, Claude Code applies them according to its rules for when `env` values take effect.